**Why do some of my Claude tool spans have a description and a type while others have neither?**

It depends on which side emitted the OpenTelemetry span. `gen_ai.tool.description` and `gen_ai.tool.type` appear only on tool spans from the Anthropic SDK, never on those from the Claude API.

On SDK spans, `gen_ai.tool.description` is the description written in the tool definition. An empty description means the attribute is left off, so an SDK span can lack it too. `gen_ai.tool.type` has the value `function`.

To check which side a span came from, read its instrumentation scope: SDK scopes start with `com.anthropic.sdk.`, and API spans use `com.anthropic.claude-platform`.